**I set `inputNeededNotifEnabled` to `true` in `~/.claude/settings.json`, and `/config` shows it on. Isn't that enough for Claude Code to push to my phone?**

Not necessarily. The **Push when actions required** row in `/config` displays whatever you put in `~/.claude/settings.json`, but the notifications themselves follow the value saved to your account. Changing the row is what saves that account value. Since yours already shows on, switch it off and then back on.

If you can't find the row, note that it appears only with feature-flag fetching on. Also remember that in a local session, these notifications about waiting permission prompts or questions are sent only while Remote Control is connected.